# Decision guide: switch or fail when a model is disabled on Amazon Bedrock

Amazon Bedrock can reject a Claude Code session's model partway through as unavailable to the account. Three setups give three different outcomes.

**Let Claude Code choose a replacement.** With no fallback model chain configured, Claude Code moves the session to another model and prints a message that starts with `Switched to <fallback> because <model> is not available`. Work continues. In auto mode the candidates are narrower, because Claude Code switches only to a model that auto mode supports on Amazon Bedrock.

This setup doesn't always switch. Among the cases where the request fails:

1. The session uses a pinned model or an application inference profile ARN.
2. It still runs the specific Sonnet or Opus version that it was started on, such as with the `--model` flag.
3. `/model` was last set, during the session, to a specific non-default Sonnet or Opus version like Opus 4.8.
4. No model that Claude Code tries is available.

**Choose the replacement yourself.** Configure a fallback model chain, and Claude Code switches to the fallback you named rather than picking one.

**Stop instead of switching.** When a rejected request should fail, two actions are needed. Set the variable:

```bash
export CLAUDE_CODE_DISABLE_MODEL_ACCESS_FALLBACK=1
```

Then remove any fallback model chain that you configured.

| What you want | Setup |
| :- | :- |
| Keep working on a model Claude Code picks | No chain, variable unset, session outside the failure cases |
| Keep working on your own choice | Fallback model chain |
| See the failure | Variable set to `1`, chain removed |